Zoom is a feature of `computer_toolset_20260801`, the computer use toolset for Claude Haiku 5.5, and it starts out enabled. A Messages API integration that declares the toolset and configures nothing else has zoom on. That default suits an environment that implements zoom. Any environment that does not implement it should switch it off by adding this setting:

```json
"configs": {"zoom": {"enabled": false}}
```